**Glossary: terms in a Claude Platform federated token exchange**

Workload Identity Federation (WIF) lets a workload trade a JWT from its own identity provider for an Anthropic token at `POST /v1/oauth/token`. These entries define the vocabulary of that call.

**Access token.** The short-lived Anthropic credential in the response's `access_token` field. It begins with `sk-ant-oat01-...` and travels in the header `Authorization: Bearer <token>`. The response follows RFC 6749 §5.1: `token_type` is always `Bearer`, and `expires_in` is an integer count of the seconds left before expiry.

**Assertion.** The OIDC JWT that your identity provider issued. It goes in the required `assertion` field of the JSON request body.

**Federation rule.** The rule that the server evaluates, named in the required `federation_rule_id` field by a tagged ID of the form `fdrl_...`. The matched rule fixes which service account the token acts as and which OAuth scope it is granted.

**Grant type.** The required `grant_type` field. Its only value is `urn:ietf:params:oauth:grant-type:jwt-bearer`, the `jwt-bearer` grant of RFC 7523.

**Organization ID.** A UUID rather than a tagged ID. It is required as `organization_id` (`ANTHROPIC_ORGANIZATION_ID` when the Anthropic SDK reads it from the environment), and the Claude Console displays it on the Organization page.

**Scope.** A string in the response that reports the OAuth scope granted by the matched rule.

**Service account.** The account that the minted token acts as, with an ID of the form `svac_...`. Sending `service_account_id` or setting `ANTHROPIC_SERVICE_ACCOUNT_ID` is optional and selects nothing. Any value supplied has to be the ID of the rule's own target account.

**Workspace.** What the minted token is scoped to, identified by a tagged ID of the form `wrkspc_...`.